Priya, a backend developer, hands a test-fixing job to a Claude Code session that runs without a terminal attached. It comes back with `Not logged in`, although her ordinary interactive `claude` sessions authenticate fine.

This is a background session in agent view, the research-preview screen opened with `claude agents`. The fix is to restart the supervisor, the background service that hosts these sessions. Priya first confirms that she has run `/login` or configured an API key. Then she runs these commands in her shell:

```bash
claude daemon stop --any --keep-workers
claude agents
claude respawn <id>
```

The `--keep-workers` flag keeps her background sessions running through the restart. She must run `claude agents` within about a minute of the stop, which starts a fresh supervisor. `claude respawn <id>` restarts the affected session, and after that she resends her message.